A consultant preparing a fundraising deck has ten years of financial history and a slide table with room for only a few columns. He wonders what to do with the rest.

Anthropic's anthropics/financial-services GitHub repository treats this case in the pitch-deck skill of the Pitch Agent plugin. Its content mapping reference, `slide-templates.md`, lists four options for source material holding more data than the template accommodates. The first is to include the most relevant or recent data points. The second is to summarize or aggregate where appropriate. The third is to add footnotes that reference the additional available data. The fourth is to recommend expanding the template, which applies if the data is critical.

The reference also says content should fit designated areas without overflow. The consultant keeps the most recent years in the table and adds a footnote pointing to the earlier history.